**We build on the Claude API through Claude Console, so I assumed we could call `/v1/organizations/plugins` with an admin key like any other admin endpoint. Is that right?**

No. The Plugins API, which includes the List Plugins endpoint `GET /v1/organizations/plugins`, is limited to Claude Enterprise organizations. A Claude Platform organization (the kind managed in Claude Console) can't use it.

There is a second exclusion: organizations with HIPAA readiness enabled can't use the Plugins API either. Two conditions therefore have to hold before the call is available to you. Your organization must be a Claude Enterprise organization, and it must not have HIPAA readiness enabled.